# Two profiles compared: the shared company profile and the privacy-legal practice profile

Setting up the privacy-legal plugin from Anthropic's anthropics/claude-for-legal repository involves two files. The plugin's cold-start-interview skill handles both, and they hold different kinds of information.

| | Shared company profile | privacy-legal practice profile |
|---|---|---|
| Path | `~/.claude/plugins/config/claude-for-legal/company-profile.md` | `~/.claude/plugins/config/claude-for-legal/privacy-legal/CLAUDE.md` |
| Template | `references/company-profile-template.md` in the plugin root | `${CLAUDE_PLUGIN_ROOT}/CLAUDE.md`, used as the section scaffold |
| Read by | The other legal plugins | Every other skill in privacy-legal |

**Contents.** The shared file covers practice setting, company name, industry, what the company sells, size, jurisdictions, regulators, risk appetite and escalation names. Questions such as playbook positions, review framework, house style and supervision model stay with each plugin. The privacy profile captures how this team works: the regulations that actually apply, what it accepts and refuses in a data processing agreement (DPA), and what a good privacy impact assessment (PIA) looks like there. The skill holds that a B2B SaaS processor and a consumer app controller have almost nothing in common, so it identifies the company's kind first.

**How each is filled in.** If the shared file exists, Claude reads it and shows a one-line confirmation, which the user can answer with "update" to change the profile. On confirmation, the company questions are skipped. If the file is absent, Claude asks those questions and saves the answers so that the other legal plugins can skip them. The practice profile is written to its config path, with parent directories created as needed, after which Claude shows a summary and offers a first task.